The Claude Academy course "Claude with Amazon Bedrock" covers using Claude models through the AWS Bedrock API. It begins with basic requests and continues through advanced agent implementations. Learners make API calls, implement tool use, build RAG (retrieval augmented generation) pipelines, work with MCP (Model Context Protocol) servers, and use Claude Code and computer use for automation.